A developer building a contract-review tool is deciding whether to split one large request into several smaller ones, and her product lead asks what it will cost in speed. The technique is prompt chaining, in which a complex task becomes sequential steps with separate prompts and each output feeds the next instruction.

Anthropic's "Best practices for prompt engineering for 2026" (November 10, 2025) states the trade plainly: chaining trades latency for higher accuracy. Latency, the wait before the result arrives, goes up because a chain needs multiple API calls. In exchange, the article says chaining often dramatically improves accuracy and reliability for complex tasks, since each individual task is made easier. She can tell her lead that users will wait longer and that the article reports the gain as frequent for complex tasks, using the word "often" rather than "always".